**Pending tool calls after a refusal or an early stop**

If Claude refused and the turn still contains `tool_use` blocks, leave those calls unexecuted and reply to them with error results. In any unfinished turn that is continued by a new `user` message instead of a resumption token, every `tool_use` block that isn't a skipped call gets an answer at the very start of that message. In the Resumable Messages beta on Claude Platform, the block that carries each answer is `tool_result`.